Rubrik Code Guardian, an AI code security service powered by Claude, is available through the Claude Marketplace. A customer that already has an Anthropic commitment can apply it to this purchase. The listing carries a "Request to buy" option and invites organizations to contact the team to work out the right path for buying the product.